**What's in an "entry bundle" from the Access Transparency log? I got a binary blob and don't know how to split it.**

An entry bundle is a run of consecutive leaf entries, served as `application/octet-stream` by the Compliance API's transparency log (beta):

`GET /v1/compliance/transparency_log/tile/entries/{index}`

Each entry is prefixed with its length as a big-endian `uint16`, as tlog-tiles specifies. Read a length, take that many bytes as one entry, and repeat.

Those entries are event plaintext: the canonical bytes of each Access Transparency event. That is the reason the whole transparency log surface requires the Activity Feed's scope. Addressing, the partial form, caching, and errors are identical to those of hash tiles.